`AnthropicFullAccess` and `AnthropicReadOnlyAccess` are two of the managed IAM policies that AWS provides for Claude Platform on AWS. The full-access policy grants `aws-external-anthropic:*`, the wildcard that matches every action under the service prefix. The read-only policy grants three entries: the `Get*` wildcard, the `List*` wildcard and `CallWithBearerToken`, the action that allows authentication with an API key. Both policies apply to `Resource: "*"`.